**Paying for a token nobody reads**

Asking Claude for one token merely to get a system prompt into the prompt cache yields a fragment that the application throws away, and a reader of the code cannot tell at once that warming was the goal. Changing `max_tokens: 1` to zero removes the fragment and the output charge and makes the purpose plain; a cache write is still billed if the prefix is not yet cached. Wherever the Claude API permits it (not with streaming, extended thinking enabled, structured outputs, forced tool choice, or Message Batches), use `max_tokens: 0`.